**Q: I had the impression that the Better Stack plugin for Claude stops at logs, dashboards and incidents, with nothing for applications or team roles. Is that correct?**

No, its tool list goes further than that. In the Claude plugin marketplace, the Better Stack plugin for Claude lists three tools for applications: `application`, `applications` and `create_application`. It also lists `clusters` and `create_cloud_connection`. For teams, there is `change_team_member_role`, whose name refers to changing the role that a team member holds. These six tools appear in the same list as the plugin's dashboard, chart, monitor and incident tools.